**Should my Pydantic class be pasted into the message?**

*My habit is to copy the class definition into the user message as text so Claude can see the fields I want. Does the Anthropic Python SDK have a proper place for it?*

It does. For structured outputs, where Claude's response follows a schema that you supply, call `client.messages.parse()` and hand it the Pydantic model through the `output_format` argument. The extracted data is on the response's `parsed_output` attribute.

```python
import anthropic
from pydantic import BaseModel


class Order(BaseModel):
    order_number: str
    total_amount: float


client = anthropic.Anthropic()
response = client.messages.parse(
    model="claude-opus-5-6",
    max_tokens=4096,
    output_format=Order,
    messages=[
        {"role": "user", "content": "Extract order data from: Order #88, total $40.00"}
    ],
)
print(response.parsed_output)
```

The message keeps only the instruction and the text to extract from.